The Usage and Cost Analytics API and the legacy Usage and Cost API both report Claude Managed Agents (beta) session usage, with different grouping fields:

| API | Group by | What you learn |
| --- | --- | --- |
| Usage and Cost Analytics API | `agent_id` or `session_id` | Usage by agent or by session |
| Legacy Usage and Cost API (usage report) | `account_id` or `service_account_id` | The account that the usage is reported under |